Support staff at a scooter-repair chain use an agent that should only look at tickets. The company's login system is Keycloak, and the developer wonders whether the permission can be left blank in the stored settings.

In self-hosted Claude Managed Agents, the fitting item is a `wag` credential in a vault. It tells the server to get the agent an OAuth token through a workload authorization grant, a beta feature. Its `auth` object has this shape:

```json
{
  "type": "wag",
  "mcp_server_url": "https://mcp.example.com/tickets",
  "scope": "tickets:read"
}
```

`type` is `wag`, `mcp_server_url` names the protected MCP server, and `scope` is one string holding a space-separated list. When `scope` is omitted, the authorization server's rules set the access. Keycloak is the exception to leaving it out: there, `scope` is always set, so this developer keeps `tickets:read`.